After a database migration, a fitness-coaching app passes its own account numbers, such as `cust-8f2a1c`, in the field that tells Anthropic which gym a request is for. The calls to Claude now fail.

That field must hold the `uprof_` ID of a user profile, the record Anthropic returns for each end customer, and not the app's own identifier. The Claude API, Claude Platform on AWS, Claude Models on Google Cloud (Anthropic managed), and Microsoft Foundry deployments hosted on Anthropic check the ID on every request. When the check fails, for example on a malformed ID, they return a `400` error of type `invalid_request_error`.

The app should look up the stored `uprof_` value and send that in the `anthropic-user-profile-id` header. The check also makes a useful test: if `not-a-profile` returns `400` and the same request with a real ID succeeds, the API reads the ID on that code path.